**Q: Am I right that the search and lineage skills in DataHub Skills hand their catalog queries off to a separate agent?**

Yes. That agent is `metadata-searcher`, one of four agents in the DataHub Skills plugin listed in the Claude marketplace. According to the listing, it is used by the `datahub-search` and `datahub-lineage` skills to delegate catalog queries. The agent executes DataHub search, browse and lineage operations, retrieves entity metadata, and returns structured results. The `datahub-lineage` skill, for its part, is the one for tasks such as tracing data dependencies, performing impact analysis and mapping data pipelines.